`_meta.ui.domain`, the field on an MCP App's resource that lets Claude conversations share one sandbox origin, accepts a single form for Claude:

```
{hash}.claudemcpcontent.com
```

Here `{hash}` is the first 32 hexadecimal characters of the SHA-256 digest of the full connector URL. The value must match exactly, since Claude validates it against that URL. Local stdio connectors have no URL and can't use the field.